**After deleting a Bundle credential I want to log which one went away. I assumed I'd read `id`, like after create. Is that the field?**

The delete response names it differently. When you delete a Claude Tag Bundle credential through the Claude Tag API (beta, Claude Enterprise organizations only), the removed credential's ID comes back in `bundle_credential_id`. In the Python SDK, with the response stored in `deleted`, you read `deleted.bundle_credential_id`.

Four SDKs spell the field their own way, and the capitalization matters:

| SDK | Field |
| --- | --- |
| Java | `bundleCredentialId` |
| PHP | `bundleCredentialID` |
| C# | `BundleCredentialID` |
| Go | `BundleCredentialID` |

Java ends in `Id`, while PHP, C# and Go end in `ID`. PHP starts with a lowercase letter, and C# and Go start with a capital.